Mei fixed two typos in her community skill this morning and pushed a commit. The skill bundles a PDF of 16 CFR 312, and she wonders whether today's edit lets her put today's date on it as checked.

It does not. In the freshness guide for the legal-builder-hub plugin, part of Anthropic's claude-for-legal repository, "last verified" means neither last edited nor last commit. The `last_verified` field records the last time the author opened the URLs listed in `verified_against` and confirmed that the bundled references still reflect what those sources say.

Mei therefore opens `https://www.ecfr.gov/current/title-16/part-312` and compares it with her PDF. If the PDF is an old version and the current eCFR shows different text, the verification has failed. She should then update the references and push a new commit, or change `last_verified` only once the references match the sources again.